An infrastructure contractor has set up Claude Desktop on third-party (3P) with Amazon Bedrock several times. For a new client whose AWS account is in a `us-gov-*` region, she reuses her usual firewall rules with the region swapped in. The logs show blocked connections to hostnames that contain `-fips`, which she never configured.

This is the app's built-in behavior. For AWS GovCloud regions (`us-gov-*`), Claude Desktop on 3P with Amazon Bedrock automatically uses the FIPS endpoints instead of the standard Bedrock hosts:

| Standard host | GovCloud host |
| - | - |
| `bedrock-runtime.<region>.amazonaws.com` | `bedrock-runtime-fips.<region>.amazonaws.com` |
| `bedrock.<region>.amazonaws.com` | `bedrock-fips.<region>.amazonaws.com` |

The first row is the model inference host, and the second is the control plane host for model discovery. The switch is automatic, so her work is on the perimeter firewall: she allows the two `-fips` hostnames, with the client's region filled in, for HTTPS on port 443.